A count of stores or employees is a quantity rather than an amount of money, so in a data pack workbook it appears as 1,250 and never as $1,250. A rate appears as a percentage like 95.0%, and each metric states its unit, whether customers, employees, stores or square feet. The ban on dollar signs for operational metrics is marked as critical in datapack-builder, a skill in the anthropics/financial-services GitHub repository, and it governs the Operating Metrics tab.